**Does a tool failure need its own block type in the Claude API?**

It does not. A failure travels in the same structure as a normal answer to Claude's tool call. The type is still `tool_result`, the `tool_use_id` still matches the `id` of the originating `tool_use` block, and `content` is still present, now containing the error text in place of the tool's output. Converting a successful result into a failed one takes one added key, written in Python as `"is_error": True`.

```python
{
    "type": "tool_result",
    "tool_use_id": block.id,
    "content": "Unknown tool: delete_calendar",
    "is_error": True,
}
```